Data residency is the name Claude Platform gives to its geographic controls, and the feature has stable status. It contains two independent settings. Inference geo picks where the model runs, request by request, through the `inference_geo` API parameter or a workspace default. Workspace geo, configured per workspace in the Claude Console, picks where data is stored at rest and where endpoint processing occurs, for example image transcoding and code execution. Neither setting changes the other.